`error.details.error_code` identifies which approval error Anthropic returned when it refuses a request with a 400 error in a workspace that has Enterprise Frontier Safeguards (EFS) on. For platforms offering EFS to their customers on Claude Platform, the field holds one of three approval values:

- `storage_not_approved`
- `human_review_exemption_not_approved`
- `access_transparency_not_approved`